**Q: `400` from Claude in Microsoft Foundry, only when the profile header is present. The profile exists in our Claude API org and I copied the ID correctly. Typo in the header name?**

Check the link before the spelling. On a Foundry deployment hosted on Anthropic, a request carrying the ID of a user profile from your Claude API organization returns a `400` for as long as the organization that holds your Foundry resource isn't linked to it. A correct ID doesn't change that.

Your Anthropic account team sets up the link, so wait for their confirmation. Once the link exists, send the ID in this header:

```
anthropic-user-profile-id: uprof_011CZkZCu8hGbp5mYRQgUmz9
```

The ID attributes the request to that end customer. If the deployment is hosted on Azure instead, talk to your account team before you send user profile IDs at all.